Roughly three runs in four ended with duplicated code folded together, against under 10 percent at baseline, and output tokens climbed about 70 to 80 percent. Those figures describe Claude Fable 5.2 on small coding tasks in Anthropic's testing. The difference between the two conditions was one prompt line that makes the model the code's owner: "You are the owner and long-term maintainer of this codebase, and its design is up to you." This is the code ownership sentence.